Since switching his Claude Code prompt to vim-style editing, Anders sometimes presses `/` expecting the list of commands and gets a search box for his past input instead. He thinks the command list has disappeared.

The cause is the mode he's in. In the NORMAL mode of Claude Code's vim editor mode, `/` opens reverse history search, the same interactive search through previous commands that `Ctrl+R` opens. It doesn't bring up the command menu there.

The empty search prompt shows a hint with the way out: press `Esc`, then `i`, then `/`. The `i` puts him in INSERT mode, and `/` typed from there opens the command menu. When Anders does want an earlier prompt back, `/` in NORMAL mode is a one-key route to the search.